**Why can't I find the Transcript under my `wrkspc_` ID?**

*I built Transcript paths from the Safety Case's `workspace_id` and got nothing. Some entries also lack a user profile, though we sent one. What gives?*

In Enterprise Frontier Safeguards (beta), take the location from `object_key`. Its folder is the workspace's UUID, which differs from the `wrkspc_` ID, or `default` if the messages name no workspace.

Each entry in the case file's `transcripts` array is described by these fields:

- `item_id`: the message ID, which is the `id` of the Messages API response.
- `user_profile_id`: the user profile that sent the message. Anthropic can omit this key even when you sent a profile.
- `object_key`: where the Transcript sits in your bucket, or `null` if Anthropic kept no copy. The object it points to can also be absent.